The debate at a grocery wholesaler has stalled: one side wants the outbound gateway to decrypt everything, and the other wants an exception for the long-running link between Claude and the pricing tools. The developer asks what the network team can configure while the argument continues.

When a forward proxy intercepts TLS for the Claude Enterprise MCP tunnel stack, there are two choices: exempt the tunnel client (`tunnel-client`) from interception, or inspect all connections. Each has its own settings, but two requests hold under both and can go in today's ticket. The proxy must pass the `anthropic-beta` header unchanged in the requests that the setup component, `setup`, sends to `api.anthropic.com`. It must also keep the `Authorization` header out of its logs. Organizations that use Tenant Restrictions have further shared requirements for `api.anthropic.com`.